**Briefing: why fixture tests miss data-gap defects**

*Subject:* the "Absent is not zero" file in the Small Business plugin of Anthropic's knowledge-work-plugins repository.

*Finding.* The file reports that its catalogue of missing-data defects shows up when skills run against real connectors, the links to a business's live tools, and not when they run against fixtures, the prepared data sets used in testing. It states the cause this way: "fixtures are complete by construction, and real data is full of holes." Unless a skill is instructed otherwise, it reads a hole as good news.

*Truncated responses.* First in the file's list of seven rules, which is ordered by how often each one bites, is the constrained or paginated call. Such a call returns a limited slice or a single page of records, and what it reports is true of that slice only. A top-N summary must never be presented as a book total. Totals are drawn from something unconstrained, for instance a balance-sheet line or a full count, and a figure that is not drawn that way is labelled as partial. The recorded case is an aging report limited to the top 10, which yielded USD 25,907 against real receivables of USD 37,055.

*Impossible dates.* The fifth rule treats any date later than today as corrupt. A reply timestamp set in the future led a skill to name that record the hottest lead in the pipeline, when it was a corrupt record with no recent contact at all. Recency scoring causes this, because it takes a future date as the most recent possible and floats the bad record upward. The instruction is to check every date against today before scoring and to handle anything in the future as empty.